# How to prepare for deploying an MCP tunnel on Claude Platform

MCP tunnels on Claude Platform, a research preview on the Claude API, give a workspace access to private Model Context Protocol (MCP) servers. Five things need to be in place before you deploy the tunnel stack, the pair of components (cloudflared and Anthropic's proxy) that runs in your network.

1. **Pick a deployment target.** Use either a Kubernetes cluster or a VM that has Docker and Docker Compose.

2. **Get a tunnel.** You can create it in the Claude Console or through the API. If you install with the Helm chart, its setup hook can create the tunnel for you during the install.

3. **Choose how the stack authenticates to the Tunnels API.** There are two options, and you select one.
   - *Programmatic access* is the recommended option. You configure Workload Identity Federation when you create the tunnel. After that the stack does the credential work automatically: it mints short-lived API tokens from your identity provider, retrieves the tunnel token, and generates a certificate authority (CA) certificate and registers it. This route needs permission to manage federation rules, a registered OIDC issuer, and a federation rule carrying the `workspace:manage_tunnels` scope.
   - *Manual* authentication relies on static credentials that you provide. You take the tunnel token from the Console, register a CA in the Console, and supply a server certificate signed by that CA.

4. **Run at least one MCP server** in your private network, so the tunnel has something to expose.

5. **Allow the required outbound connectivity** for each component of the deployment.

If you want programmatic access, check its three requirements before step 2, because federation is set up at the time the tunnel is created.